A founder based far from the UK could not travel in May and hoped to follow Anthropic's day for independent developers and early-stage founders from her desk as it happened. Watching live was not an option. Anthropic said that Code with Claude: Extended would not be livestreamed.

Remote viewers were still to get the content, only later. According to Anthropic, the sessions would be recorded and made publicly available after the event. For the London edition, dated 20 May 2026, that meant the founder's plan had to shift from tuning in on the day to watching the recordings once they had been released to the public.